**Q: Python example for attaching a user ID to a traced Claude call?**

Use OpenTelemetry baggage, the key-value pairs sent in the W3C `baggage` header. Attach a `user.id` entry to the context, call the Anthropic Python SDK, and then detach:

```python
from anthropic import Anthropic
from opentelemetry import baggage, context

client = Anthropic()

token = context.attach(baggage.set_baggage("user.id", "4f2a"))
try:
    message = client.messages.create(
        model="claude-opus-5-6",
        max_tokens=1024,
        messages=[{"role": "user", "content": "Hello, Claude"}],
    )
finally:
    context.detach(token)
```

Keep the token from `context.attach()` and pass it to `context.detach()` in `finally`, so the cleanup runs even if the request raises an exception. The entry sets `user.id` on the request's API spans. The W3C baggage propagator must be registered, and the ID should be opaque, since the API drops values containing an email address.